**anthropics/courses**

The GitHub repository anthropics/courses holds Anthropic's educational courses. Its README says that the repository currently contains five courses: Anthropic API fundamentals, Prompt engineering interactive tutorial, Real world prompting, Prompt evaluations, and Tool use. Between them they cover working with the Claude SDK, prompting techniques, measuring the quality of prompts, and implementing tool use in workflows with Claude.